Writing a cURL request by hand against Claude Models on Google Cloud (Anthropic managed) raises two questions: which credential to send, and where to put it. The place is the `Authorization: Bearer` header, which each call needs. The credential is a Google OAuth 2.0 access token whose scope is `https://www.googleapis.com/auth/cloud-platform`. On a machine that has the gcloud CLI, this command prints a token from Application Default Credentials:

```bash
gcloud auth application-default print-access-token
```